To get automatic security review of Claude's code changes in each new local Claude Code session on one machine, choose the option **Install for you (user scope)** when adding the plugin from a terminal. The panel with that option appears after you start `claude` and enter the install command for security-guidance, which comes from Anthropic's official marketplace:

```text
/plugin install security-guidance@claude-plugins-official
```

Wait for `Plugin is now active.` before treating the installation as finished.